**Claude Tag connectors and default access**

Claude Tag connectors link Claude, working in Slack, to your external systems. Until an Owner or a Claude Tag admin adds one, Claude has no access to those systems. Its default reach is limited to Slack: it can read and post in channels it has been added to, and it can search public channels by keyword. For each connector, an admin decides where it applies, with a range that runs from every channel down to a single channel.